Establishing or undermining the fact on which a case turns takes the most carefully built question sequence in a deposition outline, and no single pattern fits it. An adverse witness gets tight, closed, leading questions, a friendly witness gets controlled open questions, and a neutral witness gets a mixture, following the witness's posture. Anthropic's claude-for-legal litigation-legal plugin calls this part of the outline the pivot fact in its `deposition-prep` skill.